Authorization rules for `file:get`, `file:attach` and the other `file:` actions are required when an operator uses their own authorization service with a self-hosted Claude Managed Agents server. These actions belong to the Files API, which is in preview on self-hosted servers and lets clients upload images and documents for an agent to read. The two named actions are examples and not the full list, so the rules need to cover the `file:` actions as a group.